Priya runs product at a small sales-coaching startup. She wants a program that sits in her customers' existing Zoom calls and listens. Her engineer asks which of Zoom's two developer kits to use.

The meeting-sdk/linux skill in the partner-built Zoom plugin for Claude (GitHub repository anthropics/knowledge-work-plugins) separates the two kits by purpose. The Zoom Meeting SDK for Linux joins existing meetings as a bot. It is headless, meaning it has no UI, and it appears in the meeting as a visible participant. The Zoom Video SDK hosts custom video sessions, offers an optional custom UI, and takes part as a session participant.

Priya's calls already exist as Zoom meetings, so the Meeting SDK for Linux fits, and her customers will see the bot among the participants. The Video SDK would suit a team hosting its own custom video sessions.